**I pasted `httpx2.alias_httpx()` at the top of my test file for `anthropic` Python SDK 1.x. Is that early enough for `pytest-httpx`?**

It needs to run earlier. The alias, which makes `import httpx` resolve to the `httpx2` fork that SDK 1.x uses, must execute before `respx`, `pytest-httpx` and the test modules load. Under pytest, that means an early plugin module:

```python
# tests/_alias_httpx.py
import httpx2

httpx2.alias_httpx()
```

Register it in your pytest configuration:

```toml
# pyproject.toml
[tool.pytest.ini_options]
addopts = "-p tests._alias_httpx"
pythonpath = ["."]
```

Without the alias in place first, these mocking tools import fine but silently stop seeing the SDK's requests. Calling it after `httpx` or `httpcore` has been imported raises `RuntimeError`. If `addopts` already has a value, add the `-p` option to it.